**Do I start one session per agent, or pass the subagent IDs when I create the session?**

You start one session and point it at the lead agent only. In Claude Managed Agents (beta), the subagents are already named in the lead's definition, under `subagents.predefined_agents`. With the Python SDK:

```python
session = client.beta.sessions.create(
    agent=lead_agent.id,
    environment_id=environment.id,
)
```

From there the lead delegates to its listed agents as needed. Expect that it may also delegate to inline agents, which are unsaved agents it defines while handing out work, because they are on unless you turn them off with `inline_agents`. The `subagents` setting is part of the `multiagent_20261001` type; on Amazon Bedrock the `multiagent` block accepts only `coordinator`.